Zoom OAuth is split across two endpoints, according to the OAuth flows guide in the Zoom plugin, a partner-built Claude plugin in anthropics/knowledge-work-plugins. The authorization URL is `https://zoom.us/oauth/authorize`, and the token URL is `https://zoom.us/oauth/token`. The guide places the pair near its top as an "endpoint split to remember", ahead of its description of the individual flows.